With a demo approaching, a startup founder wants to know how an example question-answering system performs as a whole, not just how one part of it does. He is working with the Retrieval Augmented Generation (RAG) cookbook in Anthropic's claude-cookbooks repository, which provides an end-to-end evaluation built on the Promptfoo tool.

He opens a terminal, navigates to the `evaluation` directory, and defines the `ANTHROPIC_API_KEY` and `VOYAGE_API_KEY` environment variables, which must be set first. Then he runs:

```
npx promptfoo@latest eval -c promptfooconfig_end_to_end.yaml --output ../data/end_to_end_results.json
```

The command names `promptfooconfig_end_to_end.yaml`, the config file that evaluates end-to-end performance, and sends the output to `../data/end_to_end_results.json`. When the evaluation is complete, the terminal prints the results for each row in the dataset.